Priyanka has maintained her company's desktop video app on Windows for three years, and her manager has now asked her to build a browser version. She opens the web project and cannot find the object she always started from.

The singleton hierarchy guide in the video-sdk skill of the Zoom plugin, a partner-built plugin in Anthropic's knowledge-work-plugins repository, compares the two Zoom Video SDKs on this point. On Windows the root object is `IZoomVideoSDK`. On the web the root is a `VideoClient`, a singleton that `ZoomVideo.createClient()` returns:

```javascript
const client = ZoomVideo.createClient();
```

From that client she navigates to each feature instead of constructing objects herself. The web tree is also shallower. The guide puts the Windows hierarchy at 5 levels deep at most and the Web hierarchy at 4 levels at most.